Can a company's forward proxy see the MCP traffic of a Claude Enterprise MCP tunnel if it decrypts the connection? It can't. Within the connection that the proxy inspects, a second TLS session carries every MCP request and response, and the forward proxy isn't one of its endpoints. That inner session runs from Anthropic to the tunnel stack's proxy component, `mcp-proxy`.